To learn a small business during setup, Claude asks its owner seven things: what kind of business it is, how many people work there including the owner, the three biggest headaches, which tools are used day-to-day, how often to check in (daily, weekly, or only when asked), what the website and brand look like, and which output format is preferred. This interview comes from the checklist of `smb-onboard`, a skill in the Small Business plugin that Anthropic publishes in its knowledge-work-plugins repository on GitHub.